**Building per-model token accounting. When a Claude request falls back server-side, what breakdown do I get?**

Read `usage.iterations`. With server-side fallback (Messages API, beta `server-side-fallback-2026-07-01`), that array has one entry per attempt, and each reports its own `model`, `input_tokens`, `output_tokens`, `cache_read_input_tokens` and `cache_creation_input_tokens`.

Anthropic's example has two entries:

| `type` | `model` | `input_tokens` | `output_tokens` |
|---|---|---|---|
| `message` | `claude-opus-5-5` | 535 | 0 |
| `fallback_message` | the fallback model's ID | 412 | 264 |

The first row is the declined attempt, which produced no output. Both cache counts are 0 in both entries. The top-level `usage` in that example shows 412 input and 264 output tokens, identical to the `fallback_message` entry. Each attempt is billed at its own model's prices, so group by `model`.